Merch Maker, the custom merch plugin on the Claude marketplace, offers three ways to finish once the user is ready with their designs. The user can order for themselves or for the team. Alternatively, they can share a group-buy link so that everyone picks their own size. The third option is to publish a small storefront. Payment and checkout take place on merchmaker.ai rather than in the chat.